LG CNS Build Factory is a turn-key software development service that modernizes decades-old enterprise systems at production scale. It is offered by LG CNS, the IT services arm of LG Group, and Claude Code is its engine. LG CNS also adopted Claude Code as the standard development approach across the Build Center, the company's technology delivery organization of 200 engineers.